**Tunnels outside the default workspace**

Authorization in the Tunnels API depends on which workspaces the federation rule's service account is a member of. An MCP tunnel (research preview on Claude Platform) created in a non-default workspace with programmatic access, meaning Workload Identity Federation credentials, therefore needs two extra steps. First, add the service account to the tunnel's workspace. Second, hand the workspace ID to the deployment: a Helm deployment takes it in `api.wif.workspaceId`, and a Docker Compose deployment takes it in `ANTHROPIC_WORKSPACE_ID`.